**Asking for a model now and a critique later**

A candidate who wants both a working spreadsheet and an honest critique can request them in a single opening message to Claude. For the critique, the wording might be: "Review it like a senior partner would: check my numbers, evaluate my logic, and tell me specifically what needs improvement." That review happens after the candidate has written a recommendation. Before then, the same message has Claude turn the uploaded case into a spreadsheet model containing formulas and frameworks and point out the questions to concentrate on. This combination makes up the sample case interview prompt on Claude Academy.